**Seeing the requesters behind a connector request**

To find out who the requesters of a given connector request are, take the request's `directory_connector_id` and read GET /v1/organizations/connector_requests/{directory_connector_id}/requesters. Anthropic's Python SDK types each entry as `BetaConnectorRequestRequester` and wraps the entries in a `SyncPageCursor`. The call lives on the `requesters` sub-resource of the organization's connector requests, and with the SDK client `client` this beta method is written `client.beta.organization.connector_requests.requesters.list(directory_connector_id, **params)`.

```python
page = client.beta.organization.connector_requests.requesters.list(directory_connector_id)
# SyncPageCursor[BetaConnectorRequestRequester]
```